The name "structured outputs" covers a pair of Claude Platform features. JSON outputs, configured with `output_config.format`, set the format of the response that Claude writes. Strict tool use, switched on by putting `strict: true` on a tool, guarantees schema validation on tool names and inputs. One feature governs the answer and the other governs tool calls, and a single request may use either one or both.